**Q: I came across prompts/canopy/BUILD_PLAN.md in one of Anthropic's GitHub repos. What is it for?**

That file is a project specification. It tells an autonomous coding agent to build "Canopy", a sample JIRA-like project management application. It lives in anthropics/riv2025-long-horizon-coding-agent-demo, whose agent system builds full-stack applications from GitHub issues using AWS Bedrock AgentCore and the Claude Agent SDK.

The repository was built for the AWS re:Invent 2025 demo and is now archived and no longer maintained. Its README says the code is provided as-is for reference, with no further updates, bug fixes or security patches, and that anyone adapting it should treat it as a starting point rather than a production-ready template.